**Q: We prototyped with `computer_toolset_20260801` and Claude Sonnet 5 on the Claude API, but production is on Google Cloud. Will I have to rewrite my tool definitions?**

No. On August 20, 2026, both the computer use toolset (`computer_toolset_20260801`) and the browser use toolset (`browser_toolset_20260801`) became available on Google Cloud, and requests there used the same `tools` entries as on the Claude API.

Your model is covered too. The toolsets reached the Claude API a day earlier, on August 19, 2026, for Claude Fable 5, Claude Mythos 5, Claude Opus 5, Claude Sonnet 5, and Claude Opus 4.8. Google Cloud received them for those same five models.